**Q: First week as an Intune admin. What do I click to add Claude for our enrolled, company-owned iPhones?**

These steps add Claude for Intune, the managed version of Claude for iOS (Enterprise plan), in the Microsoft Intune admin center:

1. Select "Apps" in the left navigation panel.
2. Under Platforms, select "iOS/iPadOS".
3. Click "+ Create", choose the App type "iOS store app", and click "Select".
4. Search for "Claude Intune" and click "Select".
5. In App Information, set Minimum operating system to iOS 18 and click "Next".
6. Under Assignments, add user or device groups as Required (automatic install) or Available for enrolled devices (install from Company Portal).
7. Click "Next", then review and create.

Have the app-protection policy ready before anyone signs in, or they'll be signed out.